# Worked example: reading one item from List Agent Versions

A call to List Agent Versions (Claude API, Managed Agents beta) returns the versions of an agent in a `data` array. This excerpt from Anthropic's example response shows part of one item:

```json
{
  "type": "agent",
  "version": 1,
  "execution_identity": { "type": "service_account" },
  "model": {
    "id": "claude-opus-5-5",
    "effort": { "type": "low" },
    "inference_geo": "inference_geo",
    "speed": "standard"
  },
  "skills": [
    { "skill_id": "xlsx", "type": "anthropic", "version": "1" },
    { "skill_id": "skill_011CZkZFNu9hAbo3jZPRgTmx", "type": "custom", "version": "2" }
  ],
  "tools": [
    {
      "configs": [],
      "default_config": {
        "enabled": true,
        "permission_policy": { "type": "always_ask" }
      },
      "type": "agent_toolset_20260401"
    }
  ],
  "mcp_servers": [
    {
      "name": "example-mcp",
      "type": "url",
      "url": "https://example-server.modelcontextprotocol.io/sse"
    }
  ]
}
```

**Which version is this?** The top-level `version` is the integer 1, on an object whose `type` is `"agent"`.

**Which model does it name?** The name sits in `model.id`, here `claude-opus-5-5`, because `model` is an object and not a plain string. Next to `id` are `effort` (itself an object), `inference_geo` and `speed`. The `execution_identity` object has the type `service_account`.

**Which skills are attached?** There are two, each described by `skill_id`, `type` and `version`. The `xlsx` skill has the type `"anthropic"`, and the one with a `skill_...` ID has the type `"custom"`. Skill versions appear as strings.

**Which tools and MCP servers?** One toolset of type `agent_toolset_20260401` has an empty `configs` list and a `default_config` that is enabled with the `always_ask` permission policy. The MCP server entry consists of `name`, `"type": "url"` and `url`.

The full example item also includes `id`, `name`, `description`, `system`, `metadata`, `multiagent`, `created_at`, `updated_at` and `archived_at`.